**`examples/session_stores/` in the Claude Agent SDK for Python**

The `examples/session_stores/` directory received three reference adapters for the `SessionStore` session storage protocol in version 0.1.64 of the Claude Agent SDK for Python. The S3 adapter used JSONL part files and mirrored the TypeScript S3 reference. The Redis adapter used RPUSH/LRANGE lists plus a zset index. The Postgres adapter used `asyncpg` with jsonb rows. None of the three was shipped in the wheel, so users had to copy the file they needed into their own project.